**What a `--transform` Expression Runs Against in the `ant` CLI**

A GJSON path is an expression that selects or rearranges parts of a JSON value. The `ant` CLI accepts one through `--transform` and applies it to the response before printing. How the flag behaves depends on its target, which is either a whole response body or an individual item.

**Items as the target.** List endpoints normally apply the path to each item separately and leave the envelope (the pagination wrapper around the items) out of it. This command on the beta agents resource prints one line per agent, holding three fields:

```bash
ant beta:agents list --transform "{id,name,model}" --format jsonl
```

**A body as the target.** A command that returns one resource applies the path to that body. A list command run with `--format raw` also falls in this group, because the path then addresses the envelope.

The difference matters most when the path matches nothing:

| Target | Result of no match |
| --- | --- |
| Response body | An error and the body go to stderr, stdout stays empty, and the exit code is 1 |
| One item of a list or a stream | The item prints in full, and the command doesn't fail |

Each row carries a hazard. In the first, the request has already been sent, so a command that creates or changes a resource still makes that change despite the failure. In the second, a mistyped path gives no failure signal, only larger output than expected.

Error responses have a separate pair of flags. `--transform-error` reshapes them the way `--transform` reshapes ordinary responses, and `--format-error` is the counterpart of `--format`.